**Which Haiku model can do tasks inside webpages?**

*I'm new to the Claude API and want a Haiku model to work within web pages. We're on Claude Haiku 4.5 today. Is there a tool meant for that?*

There is: the browser use tool, identified as `browser_toolset_20260801`, is intended for tasks inside webpages. Claude Haiku 5.5 supports it and Claude Haiku 4.5 does not, so between those two models you need the newer one. On the Claude API, its model ID is `claude-haiku-5-5`.

Don't confuse it with `computer_toolset_20260801`, which has a similar name and the same date. That one is the toolset through which Claude Haiku 5.5 supports computer use.